Marinas subscribe to a service that has Claude turn forecast feeds into a fixed morning bulletin. No one at a marina types a prompt. The developer wants safety data in the company's own bucket but dreads vetting hundreds of small subscribers one at a time.

One Enterprise Frontier Safeguards (EFS) path skips that vetting, and only one. The offering must test as non-promptable, meaning end users can't send open-ended prompts and get open-ended output. The company must hold the key and bucket itself, and it must run on Claude Platform. A single user profile, the API record that tells requests apart, then stands for the entire application.

Cloud platforms are a different case. There, including on Claude Platform on AWS, the company asks its account team before taking this path. EFS for customer traffic is in beta and needs Anthropic's approval.